The Resy plugin, as described on its Claude marketplace listing, serves two connected purposes: discovering restaurants and booking reservations at them. The listing gives its geographic scope as the United States, saying that Resy "makes it easy to discover and book restaurant reservations across the United States." That description is the listing's own account of what the plugin is for.